Root-cause deduplication is what Anthropic's guide "Using LLMs to secure source code" (May 27, 2026) recommends for vulnerability findings, because scanners often flag one bug at multiple call sites or report multiple symptoms of a single cause. One practical approach starts with a cheap deterministic pass that matches findings with the same file, the same category and line numbers within ten lines of each other. A model then applies qualitative rules to what remains. If the harness generates proofs of concept (PoCs) and patches, another method checks whether one finding's patch also disarms the PoCs of others.